**Design note: one code path for every `tool_use` response in a Claude agent loop**

*Context.* Our agent uses the Claude Messages API with server tools, which the API executes, and client tools, which our code executes. When both kinds land in the same group of parallel calls, the response stops with `tool_use` and the server call is left unexecuted until our client results are in.

*Decision.* The loop has no special branch for a waiting server call. It treats all `tool_use` responses alike:

1. Append the response's `content` untouched as an `assistant` message after the existing history.
2. Append a user message made up solely of `tool_result` blocks, matching each client `tool_use` block once and skipping the waiting server call.
3. Resend with an unchanged `tools` array.

Following these steps every time makes detection unnecessary.

*History layout.* We don't merge the two halves of the turn. Later requests hold the first response, our `tool_result` message and the following response as three distinct entries in `messages`, in that sequence.

*Extra fields.* A response with a `container` requires its ID in the follow-up request. A waiting `mcp_tool_use` block requires the same `mcp_servers` value as the previous request.

*User input that arrives mid-turn.* We queue it. The loop continues until it sees a `stop_reason` other than `tool_use` or `pause_turn`, and then appends the queued text as a fresh user message in the same `messages` list.

*Scope.* We don't enable Resumable Messages (beta). With that feature, the tool calls may appear in previous responses of the turn, and reading only the latest `content` could miss them.